A workflow authenticates to the Claude API on pushes to `main`, then fails once a job is gated by a `production` environment. With Workload Identity Federation, this fits the most frequent GitHub Actions-side failure. The token's subject changed from `repo:your-org/your-repo:ref:refs/heads/main` to `repo:your-org/your-repo:environment:production`, and a rule written for the first format no longer matches. Pull-request runs differ as well, ending in `pull_request`. The Claude Console's authentication history records such a denial with the reason `match_subject_prefix`.